Claude prompt caching computes its prefix hash cumulatively. The hash written at a `cache_control` breakpoint covers every block from the start of the prompt through the marked block itself. Any edit within that span, whether to the breakpoint block or to one far ahead of it, gives the next Messages API request a different hash at the breakpoint, and that hash no longer equals the entry that the earlier request wrote there.